**Help Improve Claude turned off: effect on stored data**

Switching off "Help Improve Claude", the model training setting in consumer Claude accounts such as Free, Pro and Max, also affects past activity. Anthropic stops using previously stored chats and coding sessions in future model training runs. The change does not reach backward into training, however: the data stays included in model training that has already started and in models that have already been trained. Separately, conversations flagged by safety classifiers may still be used for Anthropic's trust and safety purposes.